**Q: Our repo is huge, and I want Claude Design to use it as context for a prototype. Is it going to bog down my browser?**

It might. Very large repositories are a known limitation of Claude Design, and they can lead to lag or browser issues. The suggested way around this is to link the repository from Claude Code. If the part you care about is your design system, run `/design-sync` from Claude Code to sync it, so that your designs start from your existing components. Also keep usage in mind: Claude Design counts toward the same limits as the rest of Claude, including Claude Code, and complex projects with large codebases consume more of them.